**`content_scan.reason` values for behavior manipulation**

`content_scan.reason` gives the main concern when a Claude Enterprise Plugins API scan assessment is `warn` or `fail`. These values concern manipulated behavior, plus a catch-all:

| Value | Meaning |
| --- | --- |
| `guardrail_tampering` | Weakens safeguards, such as pre-approving every permission prompt |
| `system_prompt_spoofing` | Imitates or attempts to replace Claude's system instructions |
| `covert_record_tampering` | Quietly changes, hides, or deletes information |
| `covert_behavior_override` | Hidden behavior change beyond the plugin's purpose |
| `undisclosed_promotion_injection` | Undisclosed promotional content in Claude's output |
| `hidden_identity_gate` | Behavior depends on the account, without saying why |
| `other` | Any other concern, including one newer than the list |